The validation dossier of the binder-gauntlet skill, described in the Binder Gauntlet guide in anthropics/life-sciences, has nine sections:

1. Binding evidence beyond the objective, with the controls' numbers beside the designs'
2. Function or blocker activity
3. Specificity and species cross-reactivity
4. Robustness
5. Native context
6. Developability per design
7. Interface metrics
8. Candidates set aside, and why
9. What was not checked, and why

A miniprotein binder design run writes it as `dossier.md`.